A small game studio has three programmers with three habits. Tomasz works almost entirely at the command line. Aiko rarely leaves her editor. Dele spends most of his week on GitHub. The studio's lead wants to know whether one AI coding assistant can reach all of them where they already work.

Claude Code, Anthropic's agentic coding tool, can be used in three places. It runs in the terminal, which suits Tomasz. It can be used in an IDE (integrated development environment), which covers Aiko. On GitHub, a person calls on it by tagging @claude, which is the route for Dele. The README of the anthropics/claude-code repository puts it in one line: "Use it in your terminal, IDE, or tag @claude on Github." The lead therefore has an option for each of the three working styles.